A minimal container image for Claude Code's self-hosted Agent Proxy has to ship with CA (certificate authority) certificates. The proxy relies on its machine's trusted certificates to verify two groups of servers: the Anthropic API and the hosts that sessions call. Besides the machine's trust store, the proxy honors two standard variables that point to certificates, `SSL_CERT_FILE` and `SSL_CERT_DIR`.